**Trying the new panel design in VS Code**

People using Claude Code in VS Code can try out a new look for the Claude Code panel. Doing so takes a setting and then a reload, since the setting only takes effect once that reload has happened. The setting's name is `claudeCode.newLook`, and it first shipped on November 30, 2026 as part of version 2.1.333.